Being set to **Custom roles** is the first requirement for a member of a Claude Enterprise organization to be exempted from Inference hooks, the feature that has an AI security server allow or deny governed prompts. The second requirement is that the member is assigned one of the roles chosen for exemption. A member who isn't set to **Custom roles**, or who lacks a chosen role, isn't exempted by this control. Among the rollout controls of Inference hooks, this role-based exemption goes by the name exclusions.